**The Claude Code Base Action and its working directory**

Running the Claude Code Base Action (anthropics/claude-code-base-action) in a directory is equivalent to running Claude Code in that directory. Claude reads project-level configuration from the working directory, including `.claude/`, `CLAUDE.md` and `.mcp.json`, among others. The action's own setup steps run from the same place. Since the action enforces no trust boundaries, the caller must make sure that this working directory is trusted.